**Worked example: investigating a `cmek_preserve` event**

An organization on Claude Platform has Access Transparency, which logs Anthropic's human access and content preservation to the Compliance API Activity Feed, and it uses customer-managed encryption keys (CMEK). An analyst queries for preservation events:

```bash
curl --fail-with-body -sS -G \
  "https://api.anthropic.com/v1/compliance/activities" \
  --data-urlencode "activity_types[]=cmek_preserve" \
  --data-urlencode "limit=50" \
  -H "x-api-key: $ANTHROPIC_COMPLIANCE_ACCESS_KEY" \
  -H "anthropic-version: 2026-10-21"
```

One event comes back, and its `resource_details.id` is `msg_0ExampleExampleExample`.

**Who started it?** The event type does not settle that. A `cmek_preserve` record is written when content is preserved, whether a human reviewer or an automated safety pipeline initiated it. It is the only event that automated processing can initiate.

**Which request was it?** Preservation events carry the same fields as `anthropic_access` events, the records of human views. In those events, `resource_details.id` holds the `msg_...` value that the Messages API returns as `id` in every response body. The team logged each response `id` next to its application, end user, and conversation, so joining on that value finds the request.

**Which record counts individual accesses?** The analyst relies on the Access Transparency feed for that, and uses the cloud KMS audit log as a separate confirmation of key usage patterns.

**Could the record have been changed?** The analyst verifies the organization's transparency log (beta), a signed, append-only record of Access Transparency events, by checking its inclusion and consistency proofs on the organization's own infrastructure.